A museum's developer is adapting a setup checklist for an agent that formats exhibit labels on an in-house machine. The checklist came from a Claude API project, but the museum uses Claude Models on Google Cloud (Anthropic managed), and he wants to know which lines to cross out.

For a self-hosted sandbox in Claude Managed Agents (beta) on that platform, three steps go away: generating an environment key, installing the `ant` CLI on the worker host, and starting the `ant` worker. In their place, he starts a worker he has written himself, the process that claims sessions and runs tool calls, and gives it the environment ID.

One line stays. His own machine still needs the `ant` CLI or the SDK, because checking queue stats and creating sessions happen there. Those calls use the platform's credentials instead of a Claude API key.